Where is the summary after a Python program asks Claude to summarize an uploaded PDF? It sits inside a list of content blocks, so the program selects the text ones and reads each block's `text` attribute.

```python
response = client.messages.create(
    model="claude-opus-5-6",
    max_tokens=16000,
    messages=[{"role": "user", "content": [
        {"type": "text", "text": "Summarize these meeting notes."},
        {"type": "document", "source": {"type": "file", "file_id": uploaded.id}},
    ]}],
)
for block in response.content:
    if block.type == "text":
        print(block.text)
```

`uploaded.id` is the ID from an earlier Files API upload. The list being iterated is `response.content`, the Messages API result in the Anthropic Python SDK.